In a music-theory tutor, students ask follow-up questions about a chord analysis, so each request replays the earlier turns. The developer considers Claude's status lines mere interface text and wonders whether to rewrite each block so that it holds only the last line before resending it.

The blocks should stay as they are. The lines are thinking titles, a beta Messages API feature requested by streaming with `thinking.display` set to `"titles"` and the `thinking-display-titles-2026-12-01` header. Titles take the place of the summary inside a `thinking` block, and the block works like any other `thinking` block. It goes back to the API unchanged, under the standard rules for sending thinking blocks back.

The tutor can handle the two uses separately: the status label shows only the latest title, while the conversation history keeps each `thinking` block exactly as the API returned it.